# Questions and answers: tracing a Claude Tag setting from channel to workspace

These questions follow an administrator who wants to know why a Slack channel uses a particular Claude Tag setting, using the Claude Tag beta API.

**The channel read shows `model` as null. Does that mean no value applies?**
Not necessarily. `GET /v1/organizations/claude_tag/slack_channels/{id}` reports by default only what the channel stores. Null there means the setting is unset on the channel and is inherited.

**How is the effective value found?**
Repeat the read with `include_inherited=true`. The response then accounts for the settings levels above the channel and shows what applies in it. Should any level be unreadable, the API returns 503 and does not resolve against that level.

**What if the value comes from the workspace?**
Read the workspace with `GET /v1/organizations/claude_tag/slack_workspaces/{id}`. Its default view shows what the workspace stores, with null again meaning inherited. With `include_inherited=true`, it shows what applies after the organization's Slack defaults are factored in, and it also fails with 503 on an unreadable level. In either view, `sources` identifies the settings level for each value.

**How is the workspace's value changed or dropped?**
Send `POST /v1/organizations/claude_tag/slack_workspaces/{id}` with only the settings to alter, because omitted ones are left unchanged. Sending null clears a setting so that the workspace inherits it.

**Can an update half succeed?**
No. When any value in the workspace update is refused, none of the settings in that request is stored.